The `allowed_hosts` setting is the first of two things to check when deciding whether the Claude API restrictions apply to a cloud sandbox with `limited` networking in Claude Managed Agents (beta). The restrictions apply if this setting lets sandbox code reach `api.anthropic.com` and that code also calls the Claude API. Java and PHP spell the setting `allowedHosts`, while C# and Go spell it `AllowedHosts`.